Five numbers describe how a Claude-based classifier performed on a labeled eval set. Two concern the positive cases: the share of flagged items that deserved the flag, and the share of real positives that were found. These are precision and recall. One concerns the negative cases, namely the share correctly passed over, which is specificity. The remaining two are the share of negatives wrongly flagged and the share of all cases handled correctly, known as the false-positive rate and overall accuracy. The eval reports each one separately.